Lucía, a museum's only programmer, copied a colleague's function for fetching exhibit notes into her own project. Python stops on two names it does not recognize, `json` and `AnyUrl`.

The function is `read_resource`, which a Python Model Context Protocol (MCP) client uses to fetch resources, the data an MCP server exposes for direct inclusion in prompts to Claude. It needs these imports in the MCP client:

```python
import json
from pydantic import AnyUrl
```

The `json` module handles parsing JSON responses, as in `json.loads(resource.text)` for a resource whose MIME type is `application/json`. `AnyUrl`, from pydantic, ensures proper type handling for the URI parameter when the client makes its request:

```python
result = await self.session().read_resource(AnyUrl(uri))
```

Lucía adds both import lines to the client file.